An agent's handler fails at runtime, and the logs show that a required argument never arrived, or that a numeric argument came in quoted as `"2"`. Both symptoms are possible for a Claude API tool that runs in non-strict mode, where nothing guarantees that the tool input conforms to the schema. The remedy is strict tool use, switched on by `strict: true` in that tool's definition. On models that support it, `claude-sonnet-5-6` among them, tool inputs then follow the JSON schema in responses whose stop reason is `tool_use`.